Retry or repair is the decision to make when a request fails outright in Claude's on-demand compaction beta (header `compact-2026-09-04`). For a 400, read the message, which usually names what to remove or resend. Only some 400s include an `error.details.error_code` prefixed `compaction_`, and parameter errors like an incompatible field have none. Plain retrying suits the transient server problem that can hit while a block is created or a returned block is read, which arrives as a 529 `overloaded_error` with the code `compaction_unavailable`.